**Troubleshooting: Claude gave me a convincing quote that turned out to be wrong**

*Symptom.* You asked Claude, Anthropic's AI assistant, for a quotation to support a point. The quote it displayed looked authoritative and sounded convincing, but when you checked it, it had no basis in fact.

*Cause.* You have run into hallucination, the term for the incorrect or misleading responses that Claude can occasionally produce while trying to be a helpful assistant. Ungrounded quotes are one example. The broader pattern is that Claude can write text that appears correct and is still very mistaken, so a polished tone is no evidence of accuracy.

*What to do now.*

1. Verify the quote somewhere other than Claude before you use it. Claude should not serve as your singular source of truth.
2. If the response drew on web search results, review the sources Claude cited. The original websites may hold important context or details that Claude's synthesis left out.
3. Press the thumbs down button on that response. This tells Anthropic that the particular response was unhelpful.

*When the stakes are high.* A misattributed line in a casual note costs little, but advice you plan to act on in an important decision is different. Scrutinize any high-stakes advice from Claude carefully, however confident it sounds.